`ANTHROPIC_PROFILE` names the profile that a Claude API client uses when code passes no credential and neither `ANTHROPIC_API_KEY` nor `ANTHROPIC_AUTH_TOKEN` is set. In the TypeScript SDK v1, a value that points to a missing profile makes the first request throw an `AnthropicError`, whereas v0 skipped it. Calling `loadConfig()` with no argument goes through the client's credential order too and throws that same error.